**Why someone can't open a chat artifact link from a Team or Enterprise account**

Three situations keep a recipient out. The person may be outside the organization, in which case turning on the External sharing setting doesn't help. They may be a member who isn't signed in with their Team or Enterprise account. Or the artifact may come from a project that they have no access to. These limits apply to legacy Claude chat artifacts shared through "Share & copy link."